Amara maintains a shared HTTP client at an engineering consultancy. A teammate asks her to add a call that fetches the Slack attachments of a Claude Tag Bundle, and she needs to know which version and beta headers to configure for it.

The call is List Bundle Targets, `GET /v1/organizations/claude_tag/bundles/{bundle_id}/targets`, a beta endpoint of the Claude API that lists the organization-owned Slack channels and workspaces a Bundle is attached to. It accepts two optional headers. `anthropic-version` is a string, and `anthropic-beta` is an array of AnthropicBeta values. Anthropic's example request for the endpoint sends both:

```
anthropic-version: 2026-10-21
anthropic-beta: experimental-claude-tag-2026-10-21
```

Amara can set these same two values on the new call to match that example.